An engineering director remembers that a milestone was planned in TestDino but cannot recall its number. Her QA lead, meanwhile, has the number MS-12 written down and wants everything recorded about it. The testdino-releases skill in the TestDino plugin sends these two requests to different tools.

For the director, the skill tells Claude to use `list_releases`, which it assigns to discovery, filtering, and release lookup. For the QA lead, it tells Claude to use `get_release`, which applies when the user already has a specific `releaseId` (the identifier of one release) or needs full release details. Either condition is enough. Once the director finds her milestone in the list, a request for its full details therefore also goes to `get_release`.